**`claude-opus-5-5` in the List Models example**

`claude-opus-5-5` is the `id` of the model shown in the example 200 response for List Models (`GET /v1/models`) in the beta Claude API reference. Its human-readable `display_name` is "Claude Opus 5.5". The entry places it in the `opus` model line, gives its `lifecycle` stage as `active`, and has the object `type` `model`. These five fields, with the entry's other fields omitted, look like this:

```json
{
  "id": "claude-opus-5-5",
  "display_name": "Claude Opus 5.5",
  "lifecycle": "active",
  "line": "opus",
  "type": "model"
}
```